**Sent content versus read content**

What a developer sends to the Claude API and what the model ends up reading can differ. For thinking blocks returned to a model with preserved thinking, like Claude Sonnet 5.5, the prefix check decides validity from the sent version. A feature that reshapes only the read version therefore can't register as an edit. Context editing works this way, and so does compaction at a token threshold. The rule shouldn't be carried over to on-demand compaction, where separate conditions decide whether kept thinking remains valid.